**Managing context and tailoring the experience instead of building infrastructure**

Managing context and tailoring the experience to users are the kinds of work that set one team's agent apart from another's, according to Anthropic's Applied AI team. That group has often seen developers burn cycles on security, state management, permissioning and harness tuning instead. By its account, time formerly spent on production infrastructure now goes to that differentiating work among teams that build on Claude Managed Agents, Anthropic's composable APIs for deploying agents in production. The observation is Applied AI's own, drawn from what teams have shared about their projects.